Losing access to a server in `192.168.0.0/16` right after allowing a new address range has a simple explanation in an MCP tunnel, a research preview feature of Claude Platform. The proxy's RFC1918 defaults (`10.0.0.0/8`, `172.16.0.0/12`, `192.168.0.0/16`) are overridden, not extended, once `upstream.allowed_ips` is set. Put the range that the upstream MCP server needs back beside the new entry:

```yaml
upstream:
  allowed_ips:
    - <new-cidr>
    - 192.168.0.0/16
```